**ngrok's paid plan for Zoom App developers**

ngrok's paid plan gives a developer a stable subdomain for the HTTPS tunnel to a local server, for example `https://myapp.ngrok.io`. The Zoom Apps SDK Debugging Guide in the Zoom plugin for Claude recommends it in a tip and lists the price as $8 per month. The reason for the suggestion is that free ngrok URLs change on every restart.